**Which token from the Sign in with Claude response do I actually use?**

*New to OAuth here. The token endpoint gave me two tokens, and I assumed `access_token` is the one that logs the user in.*

The one you want is `id_token`. Signing a user in doesn't require `access_token` at all. A response from `https://auth.claude.com/v1/oauth/token` in the Sign in with Claude beta looks like this example:

```json
{
  "access_token": "EXAMPLE_ACCESS_TOKEN",
  "token_type": "Bearer",
  "expires_in": 3600,
  "id_token": "EXAMPLE_ID_TOKEN",
  "scope": "openid email"
}
```

The ID token is a JWT carrying claims, meaning facts about your user, signed by Anthropic. Validate it before relying on any claim: verify the signature, then check `iss`, `aud`, `exp` and `nonce`. Alongside the two tokens, the response reports `token_type`, `expires_in` and `scope`.